**What the Go SDK takes off your hands when reading Claude Managed Agents events**

A Managed Agents session reports its activity as events. The Anthropic Go SDK (`github.com/anthropics/anthropic-sdk-go/v2`, beta namespace `client.Beta`) has a helper for each of three chores that application code would otherwise do by hand.

*Paging.* `client.Beta.Sessions.Events.ListAutoPaging` takes a session ID and `anthropic.BetaSessionEventListParams{}` and returns an iterator that fetches further pages by itself. The application advances it with `iter.Next()`, reads `iter.Current()` (each event carries `Type` and `ID`), and inspects `iter.Err()` after the loop has finished.

*Assembling partial text.* A live preview shows an agent message while it is still being written. The pieces arrive as `event_delta` events, and the SDK joins them. Two things are set up first: the stream is opened with `EventDeltas: []anthropic.BetaManagedAgentsDeltaType{"agent.message"}`, and an accumulator is declared with `var acc anthropic.BetaManagedAgentsEventAccumulator`. From then on, `acc.Accumulate(event)` is called for each event on the stream, whether it is a delta or not. At an `event_delta`, the expression `acc.AgentMessageText(event.EventID)` yields all of the message text received up to that point.

*Checking and decoding webhooks.* A webhook is an event delivered to an HTTP endpoint that the application hosts. Signature verification and parsing happen together:

```go
event, err := client.Beta.Webhooks.Unwrap(rawBody, r.Header)
```

`Unwrap` checks the signature with `ANTHROPIC_WEBHOOK_SIGNING_KEY` and returns the parsed event along with an error value.

Some decisions stay with the application: what to do when `iter.Err()` or `err` is non-nil, where to display the preview text, and how to react to each kind of webhook. For the last of these, the handler switches on `event.Data.Type`.